The Code Modernization Playbook, Anthropic's guide, says organizations develop a culture of fear around touching "working" legacy systems. In that culture, it says, "working" often means "we're afraid to verify if it actually works correctly." The guide describes the outcome as paralysis that shows up in risk-averse behavior: teams know change is necessary but fear the potential consequences of attempting it, and the status quo becomes increasingly untenable.